**New here. Which file should I open first in the Computer Toolset Quickstart, and am I stuck with its VNC driver?**

Start with `run.py` (Python) or `run.ts` (TypeScript) in the `computer-toolset` folder of anthropics/claude-quickstarts. That script builds the example driver, which executes desktop actions over VNC, and hands it to the Anthropic SDK's tool runner. It prints each of the model's messages as it arrives: the tool calls, then the final answer.

You can swap in a different driver. The `run` script relies only on the SDK's abstract computer toolset, so another driver follows the same four steps: build it, pass it in `tools`, loop over the tool runner, and close the driver when the loop ends.